**Q: I'm new to this, so bear with me. If government records are already public, what does Twinkle Hub add? Couldn't I just go and get them myself?**

The problem, according to the Twinkle Hub listing in the Claude marketplace, is the state those records are in. The listing says that public records are scattered across hundreds of agencies in inconsistent formats, and that they are often available only as bulk downloads.

Twinkle Hub does three things with them: it fetches the records, normalises them and indexes them. The result sits behind one consistent interface, so a person queries Twinkle Hub in place of handling each agency's format separately. The listing sums this up as "Official open data, made queryable."